**Is one breakpoint enough for a whole thread?**

*I marked the last message block of my thread's first request with `cache_control` and nothing after. Later turns still show some cache reads, so I'm covered, right?*

Only partly. In Claude API message threads (beta, header `message-threads-2026-08-12`), where the server keeps the conversation and you send only new messages, a breakpoint on the final block of `messages` writes the cache for the request that carries it. To get every new turn cached, each request needs a breakpoint of its own.

The reads you see are plausible: a request with no breakpoint might still read part of the conversation from the cache. That isn't the same as caching the new turn. Either mark the last block on every request, or start a new thread that sends the same top-level `cache_control` each time.